A Go service behind a restaurant ordering kiosk forces a "submit order" tool on the final turn and lowers the effort level for simple questions. The developer has read that editing tools or the system prompt can lead to a 400 error on Claude models with preserved thinking, because the edit invalidates later thinking blocks. She has begun stripping the model's earlier reasoning out before each of these switches.

Her workaround isn't needed for these two settings. In the Claude API, changing `tool_choice` or the effort level leaves thinking blocks valid, so she can send them back. The name is `ToolChoice` in Go and C#, and `toolChoice` in Java and PHP.

Thinking validity and prompt caching are separate matters. Changing `tool_choice` still invalidates the messages cache. Changing `output_config.effort` can invalidate the messages cache, and on some models the tool and system caches too.